**First start of Claude Science on Windows fails with "couldn't set up the app window engine." I'm on the office network. Is my install broken?**

Probably not; this is usually a network problem. On its first launch, the Claude Science desktop app for Windows downloads its app window engine (about 150 MB) from `downloads.claude.ai` before the window appears. The error usually means that the app couldn't reach that domain. Check your internet connection first. Because you're on a corporate network, also ask IT to allow `downloads.claude.ai`.

Keep in mind that this desktop app has closed and Claude Science now lives in Claude. Access to the standalone app ended on December 16, 2026, or January 8, 2027 for Enterprise.